**Flashcards: agent endpoints and session overrides in Claude Managed Agents**

An agent is a stored, versioned configuration, and a session is one run that references it. `agent_with_overrides` is the session-creation form that alters the configuration for that session only.

**Front:** Which HTTP method updates an agent?
**Back:** `POST /v1/agents/{id}`. Create (`POST /v1/agents`) and the permanent archive (`POST /v1/agents/{id}/archive`) also use `POST`. The two reads are list (`GET /v1/agents`) and get (`GET /v1/agents/{id}`).

**Front:** An agent is archived while a session is working. Does the session stop?
**Back:** No. Existing sessions continue to run. The agent turns read-only, new sessions cannot reference it, and no unarchive exists.

**Front:** Where does a per-session effort level go?
**Back:** In `effort`, inside the override's `model` object. A level the model doesn't support returns a 400 error.

**Front:** Which clearing attempts in an override return 400?
**Back:** There are three. `model: null` always fails with `agent_model_required`. Clearing `tools` fails while effective `skills` is non-empty, as skills require the `read` tool. Clearing `mcp_servers` fails while effective `tools` holds an `mcp_toolset` referencing one of the agent's servers.

**Front:** What does this Python SDK call start?

```python
client.beta.sessions.create(
    agent={"type": "agent_with_overrides", "id": agent.id,
           "model": "claude-opus-5-6", "system": None},
    environment_id=environment_id,
)
```

**Back:** It starts a session on the agent's latest version, with the model replaced by `claude-opus-5-6` and the system prompt cleared. The omitted `tools`, `mcp_servers` and `skills` come from the agent.